**Token counting as a PDF cost estimator**

Token counting can be used on an individual PDF to estimate what that file will cost on the Claude API. It complements the general per-page guidance, which says that extracted text typically takes 1,500–3,000 tokens and the page image at most 1,568 visual tokens. Those figures describe pages in general, whereas token counting gives an estimate based on the document you actually plan to send.